Saving a GitHub Actions identity token to disk can be done without curl. In JavaScript, you pass the audience as an argument, await the token, and write it out with `fs.writeFileSync`. The saved JWT is what Claude Workload Identity Federation exchanges for an Anthropic access token, and GitHub issues it only when `id-token: write` is granted.

```yaml
- name: Fetch GitHub OIDC token
  uses: actions/github-script@v8
  with:
    script: |
      const fs = require('fs');
      const token = await core.getIDToken('https://api.anthropic.com');
      fs.writeFileSync('/tmp/gha-jwt', token);
```

The function doing the fetching is `core.getIDToken`, which `actions/github-script@v8` exposes.